A product engineer building an internal sales-research assistant has reached the setup screen in Anthropic's Verification Portal, where he is linking the company's Azure subscription. He has no admin rights in Azure and was about to ask IT for temporary ones.

He doesn't need them. When the cloud admin is someone else, the setup commands that the portal shows can be sent to that person. Azure divides the work in two. The first command goes to someone with a Microsoft Entra role such as Cloud Application Administrator, and a subscription owner runs the second. He also has to send along the directory (tenant) ID.

Had the account been on AWS, he would click "Or use the AWS CLI" to reveal the commands for forwarding. Once the admins report that the setup finished, he clicks "I've granted access" in the portal.